**Scheduled posts that continue after a teammate departs**

A colleague has left the channel, or the organization altogether, and the weekly digest they asked Claude for still appears. That is expected behavior, since a departure does not end the schedule. The remaining members of the channel are each able to pause the digest or stop it by telling Claude. Claude Tag works this way for every routine, its name for a recurring scheduled task, as routines belong to the channel.